`handleApiError(error: unknown): string` turns a failed API call into a clear, actionable message in the mcp-builder skill's Node/TypeScript MCP server guide (anthropics/skills). It checks `error instanceof AxiosError`, and when a response exists it switches on the HTTP status, with specific texts for 404, 403 and 429 and a default that reports the status. The guide is only for projects already on v1 of `@modelcontextprotocol/sdk`.

```typescript
if (error instanceof AxiosError) {
  if (error.response) {
    switch (error.response.status) {
      case 404:
        return "Error: Resource not found. Please check the ID is correct.";
      case 403:
        return "Error: Permission denied. You don't have access to this resource.";
      case 429:
        return "Error: Rate limit exceeded. Please wait before making more requests.";
      default:
        return `Error: API request failed with status ${error.response.status}`;
    }
  }
}
```